**I'm pretty new to this. In my Unity app using the Zoom Video SDK, what's drawn in the scene doesn't always match what's going on in the session, especially when someone leaves and comes back. How should I handle that?**

The Zoom plugin in Anthropic's knowledge-work-plugins repository calls this a rendering/state mismatch, and its "Unity Common Issues" guide recommends two practices. Keep the scene state synchronized from SDK events, so that the events the Zoom Video SDK sends are what update the scene. For the leave-and-return case, reset the participant objects on leave/rejoin transitions, meaning the moments when a participant leaves the session or joins it again.